**Workspaces already linked to a customer versus new ones**

The procedure for workspaces already linked to a customer applies when an Enterprise Frontier Safeguards (EFS) customer on Claude Platform has a linked workspace before their own bucket is set up. A linked workspace is one used exclusively for that customer through their user profile. Customers without one take the other path: the platform creates a new workspace for them, then moves over whatever traffic they already send.